**Q: I came across a groundcover plugin in the Claude plugin marketplace. What would I actually use it for?**

The groundcover plugin, listed in the Claude plugin marketplace on claude.com, has two stated purposes. The first is investigating production issues with groundcover observability data, and the listing specifies that this means authorized data. The second is composing advanced queries in gcQL, the query language the plugin writes for groundcover's read-only public query tools. The marketplace description puts both in one sentence: "Investigate production issues with authorized groundcover observability data and compose advanced gcQL queries." The plugin's page offers an "Add to Claude" link and lists three included items, named groundcover, discovery and gcql-advanced.